`attachVideo()` is the Zoom Video SDK method that the `build-zoom-video-sdk-app` skill, in the partner-built Zoom plugin for Claude, says to use for rendering web video, rather than `renderVideo()`. It is called on the media stream after the camera is started, takes a user ID and a `VideoQuality` value imported from `@zoom/videosdk`, and returns an element that the app appends to the DOM. `detachVideo()` removes the video when the app is done with it.

```javascript
import { VideoQuality } from '@zoom/videosdk';

// Start your camera
await stream.startVideo();

// Attach video - returns element to append to DOM
const element = await stream.attachVideo(userId, VideoQuality.Video_360P);
container.appendChild(element);

// Detach when done
await stream.detachVideo(userId);
```